**Outbound sandbox requests refused over capital letters**

A script inside a sandbox calls `Files.Example.com` and the request is refused after an upgrade to self-hosted Claude Managed Agents 0.20.0. One thing to check is capitalization: rewrite the hostname as `files.example.com`. Lowercase hostnames are what 0.20.0 calls for in any sandbox code that sends its traffic through the egress gateway.